Detecting a declined request depends on knowing what it looks like in the feature being used. On Claude Platform, a refusal from a Claude model can show up in Managed Agents, in compaction, in threads, and in batches. How it appears in each of those, together with its timing and the fields it carries, is set out in one place: Anthropic's reference titled "Refusal responses."